The decision on entity rationalization determines which filing legal makes in the last phase of post-closing integration: a merger filing when the choice is to merge, or a dissolution filing when the choice is to wind down. Either ranks high, along with novating every contract that needs the acquiror's name, while noting the approaching expiry of rep survival ranks medium. Those tasks are the Day 180 legal-owns items in integration-management, a skill from the corporate-legal plugin in Anthropic's claude-for-legal repository.